`prefix_binding_mismatch` is the only one of the two preserved-thinking mismatch entries that signals a fault in a Claude harness: it comes from the prefix check, which tests whether the conversation before a thinking block changed. Its neighbor, `model_binding_mismatch`, comes from the model check and appears after a conversation switches models. Those entries are expected and unbilled. A model switch by itself never fails the prefix check, since the request's `model` field is not part of the conversation record.